# Timeline: what follows one Claude project tag update

This timeline traces a single change made through the Claude Admin API, whose project tag endpoints are in beta (beta header `ce-project-tags-2026-10-09`). A script moves a private project's `department` tag from `Research` to `Product`.

**The request.** The script calls Update Project Tags:

```
POST https://api.anthropic.com/v1/organizations/apps/projects/{claude_project_id}/tags
```

A `GET` on the same path is Get Project Tags, which reads the tags without changing them.

**The access check.** Nobody gave the script's author edit access to this project. In claude.ai that would rule out setting its tags, since only people who can edit a project may do so. An Admin API key with the project tag scopes reaches further: it reads and sets tags on projects throughout its organization, private ones too, except for projects that return a `404` error.

**The response.** All of the project's tags come back, not only `department`. Any request that sets or removes tags returns the full set, so even a key limited to `write:project_tags` sees them.

**The activity record.** The change adds one activity to the organization's Compliance API Activity Feed, with `type` `claude_project_tags_updated`. Had the script added a value to a tag key's list, the `type` would be `claude_project_tag_key_values_updated`. One gap exists: if the request returned a `503` error yet made the change, the feed might hold no activity for it.

**The next hours.** Reports can take some hours to pick up the change. Until then, new usage might appear under `Research` or under no value.

**A day or two later.** Reports have usually corrected themselves within 1 or 2 days.